**What happens between Claude's tool calls**

After a tool returns a result, Claude can reason about it before taking the next step. On Claude Platform this behavior is interleaved thinking. The gaps between tool calls can also carry short written notes that arrive as text without exposing the reasoning, and these are progress updates. A third signal is tied to the thinking itself: status lines naming the current work, streamed as Claude thinks, which are called thinking titles.